The `effort_default` value of a model entry is the default effort level that a self-hosted Claude Managed Agents server gives that model. Set it whenever you add an entry, for example when you add one so that the server can use a newer model without reading the provider's model list. An entry that omits `effort_default` can leave the model with the default effort level of an earlier model. Restart your servers after any setting change.